A freight-quoting agent built on Claude uses several carefully described tools and an MCP server that reaches rail timetables. Its developer considers those descriptions hard-won work and worries about a shipping client that owns the storage where readable conversation copies are written.

On Claude Platform, Enterprise Frontier Safeguards (EFS) draws a line between using a tool and defining it. Transcripts, the readable copies of prompts and responses that the client's team can open in its bucket, include tool calls and their results. They leave out tool definitions and MCP server definitions. The client would see that a quote tool was called and what came back, but not the definition.

Being left out of Transcripts isn't full concealment. A customer who holds the bucket and sends requests might still infer tool definitions, so they shouldn't contain secrets. To keep its prompts from the client, the developer should hold the bucket itself.